A site reliability engineer configured several add-ons for her team's chat agent, and only some of them seem to be present. She wants evidence of what loaded, and she wants to know what a diagnostic would actually examine.

The `debug-plugins` skill does this work. It is part of claude-tag-troubleshoot, a Claude Code plugin in Anthropic's anthropics/claude-tag-plugins repository for setting up and debugging @Claude, the agent that responds when tagged in a connected chat surface and is backed by remote Claude Code sessions.

`debug-plugins` is a step-by-step, in-container diagnostic, and it works from inside a running session. It inspects three things: the mount directories, the launch command and the startup logs. From these it determines which configured plugins and skills loaded, which failed, and why.

To use it, the engineer runs the command `/claude-tag-troubleshoot:debug-plugins`, which applies the skill to the current session.